`anthropic-efs-` is a role name prefix to avoid in your own AWS roles when using EFS customer-owned storage on Amazon S3 (Enterprise Frontier Safeguards, in beta). The setup file's bucket policy refuses any IAM role whose name begins with it, apart from that setup's own roles. Leave it out of your roles' names and paths, including the role that deploys the file. The same policy denies permanent deletes of object versions under `slab/`, rejects requests without TLS, and lets Amazon S3 deliver inventory reports.